**Specialization and inherited web limits**

Claude Managed Agents (beta) lets a coordinator agent delegate to other agents within one session. Each subagent runs in its own thread with the system prompt and tools from its own configuration. This makes specialization practical. In place of one agent that carries every tool, a team can have a read-only code inspector with `read`, `glob` and `grep`, a test writer with the web tools turned off, and a documentation scout that uses `web_search` and `web_fetch`. Narrow prompts paired with narrow tool sets are one of the good fits for a multiagent session.

Web access carries an added rule. The scout's own `allowed_domains` and `blocked_domains` do not settle what it can reach. Its calls are also bound by the lists of every agent that called it and by the coordinator's lists as they currently stand. The layers combine in the restrictive direction: a domain must be on every allow-list to survive the intersection, and a domain on any block-list lands in the union. No arrangement of delegation produces wider access than the coordinator's lists permit.

Consider a coordinator that allows only `docs.example.com` and a scout that allows only `forum.example.org`. Each configuration looks sensible alone, yet the two allow-lists are disjoint and their intersection is empty. The scout keeps both web tools, so inspecting its tool list reveals nothing wrong. The problem surfaces at call time, when every search or fetch fails with `url_not_allowed`.

A specialist's configuration therefore answers two separate questions. The tool set determines whether the agent has a web tool at all, and the layered domain lists determine whether any call to that tool can succeed.